**Can my Claude Code status line be a .ps1 file?**

*I write everything in PowerShell and would love to keep it that way. But I also have Git Bash on this Windows machine. Does that force me to write the status bar script in Bash?*

No, PowerShell is fine. Invoke the script through `powershell` in the `statusLine` entry of your `settings.json`:

```json
{
  "statusLine": {
    "type": "command",
    "command": "powershell -NoProfile -File C:/Users/username/.claude/statusline.ps1"
  }
}
```

Claude Code on Windows routes status line commands through Git Bash when it is installed and through PowerShell when it isn't, and this form works under either route. Keep the forward slashes in the path, because Git Bash would consume unquoted backslashes as escape characters and the command would fail with no visible error.